**Q: Any warnings about what goes into the path filter when listing memories with Anthropic's Terraform provider?**

One warning applies. The filter is the `path_prefix` argument of the `anthropic_beta_bedrock_memories` data source, which restricts the listing to memories whose path starts with a prefix such as `/notes/`. The value you give it appears in request URLs. For that reason, do not include secrets or personally identifiable information in `path_prefix`. A plain label such as `/notes/` is the kind of value that fits. Apart from that warning, the format rule is that the prefix must end with `/`, and you can omit the argument altogether to list the whole store.